When most entries in a gap tracker show that policies already satisfy the regulation, Anthropic's claude-for-legal regulatory-legal plugin treats that as a warning sign, since the comparison is probably being run against the wrong policy. Entries of that kind are expected to be uncommon. They exist purely to leave an audit trail, and no reminder is sent automatically for them. The gap-surfacer skill records them by setting `gap_type` to `none`.